The `--admin` flag extends what `ant auth login` asks for in the `ant` CLI for the Claude API. The scopes of a normal sign-in are still requested, and `org:admin`, which needs the admin role, is added to them. Some sign-ins fail with `This organization doesn't allow signing in without an API key`. In that case, rerun the admin setup commands with `--scope "org:admin"` where `--admin` stood. Expect a more limited token from that route: it manages the organization, but calling Claude with it isn't possible.

```bash
ant auth login --profile admin --admin
# Fallback after the error:
ant auth login --profile admin --scope "org:admin"
```